**Getting test data for a LlamaIndex and Claude RAG pipeline**

Any retrieval-augmented generation (RAG) demo needs a document to search. For its download step, the Python notebook "RAG pipeline with LlamaIndex" (Claude Cookbook, published March 1, 2024) pulls a plain-text essay by Paul Graham out of the run-llama/llama_index repository on GitHub. Two shell commands run from the notebook do the work:

```python
!mkdir -p 'data/paul_graham/'
!wget 'https://raw.githubusercontent.com/run-llama/llama_index/main/docs/examples/data/paul_graham/paul_graham_essay.txt' -O 'data/paul_graham/paul_graham_essay.txt'
```

The `-O` option names the local copy, which ends up at `data/paul_graham/paul_graham_essay.txt`.